`$e->type?->value` is the expression that yields an API error's type string in the Anthropic PHP SDK. Here `$e` is a caught `APIStatusException`, and `?->` is PHP's nullsafe operator, which returns null when `type` is null. The result is a string such as `"rate_limit_error"`. In the pattern below, `...` stands for the request arguments.

```php
try {
    $client->messages->create(...);
} catch (\Anthropic\Core\Exceptions\APIStatusException $e) {
    echo $e->type?->value;
}
```